A developer on a sales automation product adds `vault_staging.yaml` at the project root and runs `ant apply .`. Her `environment_staging.md` is picked up by its name, yet no vault shows up in the plan.

This is deliberate. `ant apply`, the CLI command that syncs Claude API resources with files, can normally infer a kind from the start of a file name, but vaults are the exception. The reason is that other tools call their secrets files `vault.yml`.

She has two fixes. One is to move the file into the `vaults/` directory. The other is to leave it in place and declare the kind at the top level:

```yaml
type: vault
display_name: Staging
```

A vault's fields are `display_name` and, optionally, `metadata`. Vault files require CLI version 1.34.0 or later.